`keybindingFlavor` is a deprecated Claude Code setting. Since v2.1.261 it has no effect, because the word-editing keys in the prompt always follow readline conventions, as they do in Bash. The key is a string, either `"classic"` or `"readline"`, is unset by default, and can appear in any settings file: user, project, local, or managed. Claude Code still accepts it, so a file like this one stays valid even though the value changes nothing:

```json
{
  "keybindingFlavor": "readline"
}
```